When does an Anthropic SDK user have to set a beta header manually for Claude Managed Agents? Almost never. The product is in beta and its features depend on such headers, but the SDK attaches them to agent, environment, session, vault, deployment, deployment run and memory store calls. The case left to the developer is listing a session's files: `client.beta.files.list` with a `scope_id` filter needs `betas: ["managed-agents-2026-04-01"]` written out, because the files namespace does not supply it.